**First time kicking off a dynamic workflow in Claude Managed Agents. My instinct is to post the task and then start listening. Good plan?**

Reverse it: open the stream, then send the message. With the Managed Agents beta in Python, the `user.message` goes inside the `with` block, before iteration begins (`task` is the text of your request):

```python
with client.beta.sessions.events.stream(session.id) as stream:
    client.beta.sessions.events.send(
        session.id,
        events=[{"type": "user.message", "content": [{"type": "text", "text": task}]}],
    )
    for event in stream:
        ...
```

TypeScript follows the same order by awaiting the stream call first:

```typescript
const stream = await client.beta.sessions.events.stream(session.id);
await client.beta.sessions.events.send(session.id, {
  events: [{ type: "user.message", content: [{ type: "text", text: task }] }],
});
```